A CI job, a server or a container that runs Claude's `ant` CLI is a non-interactive workload, and the authentication method to use there is Workload Identity Federation. A developer who is building locally, or running scripts on a personal machine, is in the other situation. That case is what interactive sign-in is designed for, and its command is `ant auth login`.